# Troubleshooting: "thinking.type.disabled" is not supported on Claude Opus 5.6

**Symptom.** After a model ID change to `claude-opus-5-6`, a Messages API call fails with status 400 and this message:

```text
"thinking.type.disabled" is not supported for this model. Use "thinking.type.adaptive" and to minimize thinking, set "output_config.effort" to "low".
```

**Cause.** The request contains `thinking: {"type": "disabled"}`. That setting worked on a model such as Claude Opus 5, but Claude Opus 5.6 does not let a caller turn thinking off.

**Fix.** Delete the `thinking` field or change its type to `"adaptive"`. If the setting was there to save tokens, lower the effort level, the setting that governs how much the model thinks. Here is the original Python call for Claude Opus 5:

```python
client.messages.create(
    model="claude-opus-5",
    max_tokens=16000,
    thinking={"type": "disabled"},
    messages=[{"role": "user", "content": "..."}],
)
```

The replacement for Claude Opus 5.6 drops `thinking` and adds `output_config`:

```python
client.messages.create(
    model="claude-opus-5-6",
    max_tokens=16000,
    output_config={"effort": "low"},
    messages=[{"role": "user", "content": "..."}],
)
```

**A mistake to avoid.** Removing `thinking` alone clears the error, but the request then runs at the default effort of `medium`. To minimize thinking, set `low` explicitly. The remaining levels are `high`, `xhigh` and `max`.

**Follow-up check.** Code written for a model with thinking disabled may treat the first content block as the reply. On Claude Opus 5.6, `thinking` blocks can arrive first, so loop over `response.content` and use the blocks whose `type` is `"text"`.